**Q: I want to alert on failed Claude calls from traces. What marks a failure, and how do I tell a rate limit from a network problem?**

On an anthropic SDK OpenTelemetry span, status `OK` means the call returned and `ERROR` means it raised. For failures, the `error.type` attribute gives the reason in one of three forms:

- An API error type, such as `rate_limit_error` or `overloaded_error`.
- An HTTP status, such as `502`.
- A transport failure, which is `connection_error` or `client_timeout_error`.

So alert on status `ERROR` and group by `error.type`. A truncated answer still counts as a call that returned, so catch those separately with `anthropic.message.stop_reason` equal to `max_tokens`. SDK tracing is in beta, and span names and attributes can change between versions.